How often does Claude Code send her alerts during a long refactoring session, and about what? Farah, a data engineer, wants a record she can analyze later in the logging system her team already uses.

The Notification Logging pattern covers this. It is one of the common hook patterns in the plugin-dev plugin of Anthropic's anthropics/claude-plugins-official repository, and it logs all notifications for audit or analysis. A hook of type `command`, which runs a shell command, is attached to the `Notification` event with the matcher `*`:

```json
{
  "Notification": [
    {
      "matcher": "*",
      "hooks": [
        {
          "type": "command",
          "command": "bash ${CLAUDE_PLUGIN_ROOT}/scripts/log-notification.sh"
        }
      ]
    }
  ]
}
```

The configuration calls `log-notification.sh` in the `scripts` folder under `${CLAUDE_PLUGIN_ROOT}`. The pattern's stated uses are tracking user notifications and integrating with external logging systems, so Farah would place the code that forwards entries to her team's system inside that script.